An IT administrator at a game studio emails a list of Claude Code configuration rules to forty developers and hopes that everyone applies them. He wants control at the organization level instead.

Server-managed settings are an organization-level control in Claude Code. They are available with a Claude subscription, meaning a claude.ai sign-in, on the Team and Enterprise plans. If the studio is on either plan, this is the feature to use.

One group at the studio reaches Claude through Amazon Bedrock, and those developers are out of range. Server-managed settings aren't available on Amazon Bedrock, Claude Platform on AWS, Google Cloud (Anthropic managed), Google Cloud (Google managed), or Microsoft Foundry. Settings configured in a claude.ai Team or Enterprise organization also don't reach a session that authenticates with an Anthropic Console API key. The managed settings file, a separate mechanism, works on every provider.